**Decision guide: `description`, `metadata` or `betas` on a Bedrock memory store**

`anthropic_beta_bedrock_memory_store`, a resource in the public beta Anthropic Terraform provider, declares a named container for agent memories on Amazon Bedrock. Three of its optional arguments accept strings that you choose, and each one serves a different reader.

**Is the text meant for the agent?** Use `description`. It is free text about what the store contains, with a limit of 1,024 characters. Sessions that attach the store show it to the agent, so write it to help the agent.

**Is it a label for your own use?** Use `metadata`, a map of string keys to string values. A store accepts at most 16 pairs. Each key can be up to 64 characters long and each value up to 512.

```terraform
resource "anthropic_beta_bedrock_memory_store" "example_beta_bedrock_memory_store" {
  name        = "User Preferences"
  description = "Per-user preferences and project context."
  metadata = {
    team = "support"
  }
}
```

Here the description addresses the agent, while the `team` pair is the owner's own label.

**Is it a value for the `anthropic-beta` header?** Use `betas`, a list of strings. These values are added to two others: `managed-agents-2026-04-01`, which is always sent, and whatever the provider's own `betas` setting holds. There is therefore no need to list `managed-agents-2026-04-01` yourself. An edit that touches only this list updates the resource in place. Should the API stop accepting one of the values, fix the list and run `terraform apply -refresh=false`.